A retailer's inventory agent proves its identity to internal warehouse services with a signed token. On hosted Claude Managed Agents, those services accepted a credential that Anthropic signed. The developer moving the agent to a self-hosted server wants to know how to keep getting Anthropic's signature.

That hosted feature is the workload authorization grant, and grants that Anthropic signs aren't available on a self-hosted Claude Managed Agents server. The reason is that a self-hosted server is its own token issuer.

The replacement is to have the retailer's server sign a token for each agent. The developer should plan this as part of the migration and review any warehouse service that expects Anthropic as the signer, because the tokens it receives will now be issued by the retailer's own server.